The history pass is the part of a Claude Managed Agents reconnect that replays past events before the live stream is read. In TypeScript, with `seenEventIds` as a `Set<string>` and `handle` as the application's event handler:

```ts
for await (const event of client.beta.sessions.events.list(session.id)) {
  if (!event.processed_at) continue
  seenEventIds.add(event.id)
  handle(event)
}
```

Each processed event is recorded as seen and handled. An event lacking `processed_at` is still queued, so it is neither handled nor added to the set; the live stream delivers it once it has been processed.